While debugging storage growth, a developer of an internal code review bot wants a list of the files that Anthropic wrote to and removed from her company's Amazon S3 bucket. AWS CloudTrail **Event history** shows Anthropic assuming her IAM roles, yet no object activity appears at all.

Nothing is broken. The bucket serves as customer-owned storage for Enterprise Frontier Safeguards (in beta on Claude Platform), and reads, writes, and deletes of its objects are Amazon S3 data events. **Event history** leaves data events out, although it does list the calls in which Anthropic assumes a role.

To have CloudTrail record object-level activity, she turns on data event logging for the bucket. AWS bills for that logging, unlike the role records, which **Event history** keeps for 90 days without any setup, so she factors the charge into her decision.